**Q: I just cloned the Anthropic SDK for Rust and I'm a bit lost. Where do the methods live, and where does a request actually get sent?**

Four directories cover it, as the repository's CLAUDE.md describes them:

- `src/resources/` has a handle per resource, with its methods.
- `src/types/` mirrors it, with each method's params and the models.
- `src/dispatch/` is the one request loop, handling headers, retries, deadlines, redirects and error mapping. Every method goes through it.
- `src/transport/` is the seam to the HTTP client and the timer.

The last one comes with a constraint. The crate builds without reqwest and tokio, so nothing outside the `reqwest` and `rt-tokio` features names them.